**User profiles shared between the Claude API and three cloud platforms**

A user profile attributes Claude requests to an end customer, and a single profile with a single ID can cover the Claude API, Amazon Bedrock, Claude Models on Google Cloud (Google managed) and Microsoft Foundry. If you serve end customers on the Claude API as well as on those platforms, create every profile in the organization that serves them on the Claude API. Avoid opening a new organization per platform for profiles, and keep them out of a separate organization you use for your own usage.